**The `mcp__<server>__<tool>` naming pattern**

`mcp__<server>__<tool>` is the form that tool names take in the Claude Agent SDK when the tools come from an MCP (Model Context Protocol) server. A server configured under the name `git` yields tools such as `mcp__git__git_log`, `mcp__git__git_status` and `mcp__git__git_branch`. The Claude Cookbook's Python example allows that server's tools by listing only the prefix and server name, where `git_mcp` is the dictionary that defines the `git` server:

```python
ClaudeAgentOptions(
    mcp_servers=git_mcp,
    allowed_tools=["mcp__git"],
)
```